# Code review: a proposed `.claude/settings.json` for Claude Code

The pull request adds this project-level file, described as "no workflows, a hard limit of four agents, fewer skills."

```json
{
  "workflowKeywordTriggerEnabled": false,
  "workflowSizeGuideline": "small",
  "skillOverrides": {
    "legacy-context": "name-only",
    "deploy": "off"
  },
  "syncClaudeAiSkills": false
}
```

**`workflowKeywordTriggerEnabled`: description is too broad.** This line only stops the word `ultracode` in a prompt from triggering a dynamic workflow. Saved workflow commands, `/workflows`, and the `ultracode` effort setting are untouched, so "no workflows" is inaccurate.

**`workflowSizeGuideline`: right value, wrong promise.** `"small"` asks Claude to aim for fewer than 5 agents and suits a team that wants to bound workflow spending. It is passed along as advice, not as an enforced cap, so drop "hard limit." The alternatives are `"medium"` (fewer than 10), `"large"` (fewer than 50), and `"unrestricted"`, which gives no guideline and lets Claude size the workflow to the task. Without the key, `"medium"` is the default; Pro plan sign-ins on Claude Code v2.1.271 or later already default to `"small"`.

**`skillOverrides`: approved.** Claude will see `legacy-context` listed by name without its description. `deploy` disappears from Claude's skill list and from `/` autocomplete.

**`syncClaudeAiSkills`: must move.** This key, which stops terminal sessions from downloading a claude.ai account's skills, is not read from the project file. Its scope covers user settings (`~/.claude/settings.json`), local settings (`.claude/settings.local.json`), managed settings, and files passed with `--settings`. Remove it here and place it in one of those.